Resending is the wrong move when a new plugin was created in a Claude Enterprise organization but never finished registering. The recovery is to upload the identical files as a version of the plugin identified by `details.plugin_id`. The Plugins API marks this case on `POST /v1/organizations/plugins` with `503` `registration_pending`. A different `5xx` status leaves open whether the plugin was created, and the step to take then is checking whether the upload was stored.